Things shipped, milestones achieved and tasks created belong together as a record of what a team has accomplished, and Anthropic's internal-comms skill files them under the heading Progress. Top-of-mind, high-priority work that the team means to do in the coming period goes under Plans. These are two of the three sections of a 3P update, as laid out in `3p-updates.md` in the anthropics/skills repository; the third is Problems.